**Which `ant` version do I need for attaching to a running agent session, and is it read-only?**

Version 1.32.0 of the `ant` CLI introduced it on September 10, 2026. The command attaches your terminal to a Claude Managed Agents session:

```
ant beta:sessions connect
```

It is interactive rather than read-only. While connected, you can follow the session live, send it messages, and allow or deny tool calls that are waiting for approval. If a browser view suits you better, pass `--web`. The CLI then serves the Claude Console's session viewer locally and opens the session there instead of in the terminal.